**`agent.query` when a turn is cut off**

`agent.query` is the root span of a turn in Claude for M365 (Claude for Excel, PowerPoint, Word, and Outlook) telemetry, and it holds the user's prompt. If the task pane is closed or reloaded mid-turn, this span usually still reaches the custom OpenTelemetry collector, marked with an error status. Delivery is best effort, so it can fail to arrive. In that case the collector has no prompt for the turn, and the turn's other spans refer to a parent span that never shows up.